**User OAuth and server-to-server keys for Zoom Phone, compared**

The Zoom plugin for Claude, a partner-built plugin in the anthropics/knowledge-work-plugins repository, lists four identity-related environment variables for Zoom Phone integrations. Two are always required, and the other two depend on the authorization pattern: user OAuth or server-to-server (S2S).

| Variable | Status | Purpose | Location in Zoom Marketplace |
| --- | --- | --- | --- |
| `ZOOM_CLIENT_ID` | Required | OAuth app identity for Phone APIs | General OAuth app -> App Credentials |
| `ZOOM_CLIENT_SECRET` | Required | OAuth token exchange | General OAuth app -> App Credentials |
| `ZOOM_REDIRECT_URI` | Required for user OAuth | OAuth callback URL | OAuth redirect/allow list |
| `ZOOM_ACCOUNT_ID` | Optional (S2S patterns) | Account-level service integrations | Server-to-Server OAuth app credentials |

The redirect URI belongs to the user OAuth pattern. It stores the OAuth callback URL, and the plugin's reference points to the OAuth redirect/allow list in Marketplace as the place to find it.

The account ID belongs to the S2S pattern. It is marked optional, it serves integrations that work at the account level as a service, and it comes from the credentials of a Server-to-Server OAuth app rather than from the General OAuth app that supplies the client ID and client secret.

Two general notes accompany these keys. OAuth secrets should be kept on the server side only. After an app's scopes are changed, the app has to be re-authorized.